`repositories` and `read_only_repositories` are the two lists of GitHub repositories that every Claude Tag Bundle has, as exposed by the Claude Tag API (beta, Claude Enterprise only). The first is the write access list, and write access includes reading. The second is the read-only list. In this Bundle, Claude in Slack can write to `acme/api` but only read `acme/docs`:

```json
{
  "type": "bundle_repositories",
  "bundle_id": "capp_011CZkZjLP1cWxj5EtMmdgbq",
  "repositories": ["acme-labs/*", "acme/api"],
  "read_only_repositories": ["acme/docs"]
}
```